**Briefing: "Claude for Business Development Representatives"**

"Claude for Business Development Representatives" is an Anthropic webinar available on demand. It shows the workflows that Anthropic's own business development team runs every week in Claude Cowork. Its two presenters both work in sales development at the company: John Albert is listed as Sales Development at Anthropic, and Taylre Duarte is Head of Global Sales Development at Anthropic.

The session starts with setup, covering how to equip Claude Cowork with the connectors and skills that business development workflows need. Two workflows are then built live.

The first deals with email. By Anthropic's account, the team's inbox grew from 50 emails a day to hundreds, and the team turned it into an inbox that drafts replies automatically. The drafts follow the rep's tone and format, and they arrive ready for the rep's sign-off.

The second is an overnight account sweep. It runs across every account and checks for warm signals, with hiring intent and funding news as the named examples. Its purpose is that business development representatives, abbreviated BDRs, start the day already knowing where to focus.

In order of presentation, Albert and Duarte walk through the inbox workflow first and show the overnight sweep after it.